**Code review: attaching a CMEK external key with the Claude Admin API**

A pull request adds customer-managed encryption key (CMEK) setup to a provisioning tool. The tool uses the Admin API, which manages an Anthropic organization, through the Python SDK's `client.beta.organization` accessor (releases from August 26, 2026 on). The author's description says: "I planned to do everything with `ant` commands, and I looked for an attach method on `external_keys`."

**Comment 1: keep the key steps in the SDK or on REST.** CMEK external keys are handled at `/v1/organizations/external_keys`. In Python the accessor is `client.beta.organization.external_keys`, with two methods, `create` and `validate`. No `ant` CLI command is listed for external keys, so these steps should call the SDK or the REST path.

**Comment 2: attachment belongs to the workspace.** Neither `create` nor `validate` links a key to a workspace. That link is made by updating the workspace and passing the key's ID as `external_key_id`:

```python
client.beta.organization.workspaces.update("<workspace-id>", external_key_id="ekey_...")
```

**Comment 3: the workspace resource covers the rest of the tool's needs.** `update` is one of five methods on `client.beta.organization.workspaces`; the other four are `create`, `retrieve`, `list` and `archive`. All of them address `/v1/organizations/workspaces`. An operator who wants to look up the target workspace from a shell can run:

```bash
ant beta:organization:workspaces list
```

The CLI's workspace verbs are `create`, `list`, `update` and `archive`.

**Requested change.** Use `external_keys.create` and `external_keys.validate` for the key itself, and use `workspaces.update` with `external_key_id` for the attachment.